A request goes upstream in exactly one case: a well-formed allow for its id reaches the proxy in time from the decider, the external process that holds the policy. A deny, a malformed answer, a late answer or no answer at all leaves the request refused. This behaviour is called failing closed, and it is the rule that srt-proxy, the standalone proxy of Anthropic's Sandbox Runtime, follows for timeouts and failures.